**Q: The screen AI generated for me has all the data on it. Doesn't that mean the information hierarchy is fine?**

Having all the data present does not settle it. In Claude Academy's lesson "Discernment for user experience", part of "AI Fluency for Builders", the Information Hierarchy criterion asks whether the most important information is the first thing users see. A screen can contain every value and still fail if something less important draws attention first. To apply the test, decide what matters most to your users, open the AI-built interface, and note what you see first. The lesson's exercise also has learners cover information hierarchy in the design spec before rebuilding with AI.